Triggering an Agent Skill means that Claude reads the Skill's `SKILL.md` file through a Bash tool call. On models that support Skills, such as `claude-opus-5-5`, the agent's system prompt has a short snippet appended for each available Skill. When one fits the request, Claude issues a call like this one for the `pdf` Skill:

```bash
cat /mnt/skills/pdf/SKILL.md
```

The contents of the file come back as the tool result, which is how they enter the context window.